**Why some Claude accounts get no connector sign-up offer**

A member of a Claude Enterprise organization adds your connector and sees no sign-up offer, although the connector's claude.ai test page can display one for such accounts. The offer is also skipped when an admin controls how members sign in to the connector, and when someone adds it for an entire Team organization, whose members get it at their first connection. Anyone who already holds the connector and finished signing in to your product must remove and re-add it to see the offer again. That offer is the **Continue with Claude** dialog box of sign-up from your connector (beta).